**Globs in `allowed_tools` need an `mcp__<server>__` prefix**

`allowed_tools` in the Claude Agent SDK (`allowedTools` in TypeScript) accepts a tool-name glob only after a literal `mcp__<server>__` prefix that names one server you configured. `mcp__puppeteer__*` matches every tool from the `puppeteer` server, and `mcp__github__get_*` matches the `get_` tools from the `github` server. A glob with no server name, such as `allowed_tools=["*"]` or `allowed_tools=["mcp__*"]`, is ignored and auto-approves nothing.

```typescript
const options = {
  allowedTools: ["mcp__puppeteer__*", "mcp__github__get_*"]
};
```